Noor, a release manager, likes the idea of a recurring summary that tells people at a glance whether systems are calm or troubled. She asks what her team must decide to get one.

Anthropic's oncall-kit repository calls this the weather report, and its `oncall-setup` skill offers it in Phase 2 (Interview). It is opt-in. Skipping is the default and is fine, since status stays available on demand. Before the team chooses, Claude shows the cost anchor from `templates/routines.md` and the cadence-guard design.

Opting in puts three things into `ONCALL.md`: the cadence targets, the report-page binding and the mood tier-boundary table. That table holds the two base signals and the human-set boundaries that map each one to `sunny`, `partly_cloudy`, `overcast` or `stormy`. The weather skill refuses to run without it.